# Code review: reusing `eventId` as `webhook-id` in an MCP Events server

This review covers a Python server that implements webhook delivery from the MCP Events extension (SEP-3415, created 2026-10-05, Final; the current specification is authoritative for later changes). In webhook mode, the server POSTs signed events to a callback URL. Here `event` is an occurrence of the form `{eventId, name, timestamp, data, cursor}`.

```python
headers["webhook-id"] = event["eventId"]
```

**Finding 1: deliveries get lost.** The two identifiers live at different levels. `eventId` is application-level and names the upstream event. `webhook-id` is transport-level and names one delivered message, so receivers can discard retries as Standard Webhooks intends. One upstream event can match several subscriptions that deliver to the same receiver. With this line, those deliveries share an ID, and a receiver that deduplicates on `webhook-id` accepts the first and silently drops the others.

**Finding 2: the signed string can become ambiguous.** The upstream controls `eventId`, so its content is outside the server's hands. A server-generated `webhook-id` is always header-safe and contains no `.`, which removes that risk. Off-the-shelf senders such as Svix also generate `webhook-id` themselves.

**Suggested change.** Generate an ID once for each delivered message, and keep it for that message's retries.

```python
import uuid

headers["webhook-id"] = uuid.uuid4().hex
```

**Leave `eventId` alone.** It should not be randomized as part of this fix. The server assigns `eventId`, and it SHOULD be the upstream's stable identifier. That stability lets client-side deduplication collapse one upstream event that arrives by two paths, for example a webhook emit and a poll backfill. A server SDK generates an `eventId` only when the author supplies none.